**Q: What's the phone number for Claude support? I'd rather talk to a person than type everything out.**

There isn't one. Anthropic supports Claude and Console accounts in writing, through two channels: the support messenger and email. Phone, video and live chat support are not offered, so even when a human specialist takes your case, the exchange happens as written messages.

One exception covers live help. Enterprise customers who need a live working session can arrange it through their Anthropic account team. If you aren't an Enterprise customer, open the support messenger from your account and describe the problem there. The support options available to you depend on your plan.